Satispay ran a structured 30-day evaluation in mid-2025 that compared Claude Code with another AI coding tool. The test used real tickets across the payment company's Java and Spring services. Its rubric covered code generation quality, refactoring, adherence to internal patterns, multi-file context understanding, test generation and documentation. According to Anthropic's case study, Claude won on every dimension except IDE integration.